Sales analyst Camille keeps running a charting program by hand after Claude prepares her numbers. A custom skill, a folder with a `SKILL.md` instruction file, can include scripts that Claude runs while following it, so that step can move into the skill.

Scripts go in a `scripts/` folder inside the skill's own folder, next to `SKILL.md`. When the skill is part of a plugin, the layout looks like this:

```text
my-plugin/
└── skills/
    └── render-chart/
        ├── SKILL.md
        └── scripts/
            └── render.py
```

A script can use any language available where the skill runs. In Claude Code, that means whatever is installed on her machine. In chat on claude.ai, it means what the code-execution environment provides. Camille's program is in Python, so for Claude Code she checks that Python is installed locally.